An engineering manager's week is spread across team chat, email, a task tracker and code repositories. She wants Claude to work with those tools and asks how to link them, and whether she has to predict every tool she might need.

In Claude Cowork, users connect their apps by authenticating MCP connectors, which are the links between Claude Cowork and outside apps. Anthropic's Claude Cowork product guide names Slack, Gmail, Drive, Asana, and GitHub, among others, and advises authenticating the ones she uses most the first time she opens Claude Cowork. She does not have to anticipate everything. Claude Cowork also suggests a connector whenever a task implies one, so an app that she skipped during setup can come up later, when a request calls for it.